Noun phrases and action-oriented names are the two acceptable alternatives to gerund-form names (verb + -ing, such as `processing-pdfs`) for Agent Skills. A noun phrase names the task as a thing, as in `pdf-processing` or `spreadsheet-analysis`. An action-oriented name leads with a plain verb, as in `process-pdfs` or `analyze-spreadsheets`. Either style can go in the `name` field of the Skill's `SKILL.md` frontmatter.